**Validation and audit trail for custom skills**

Validation and Audit Trail are two security considerations from the Claude Cookbook for custom skills, the packages of organizational knowledge and scripts that you build for Claude. Validation concerns the code in a skill: its scripts should sanitize the inputs they receive. Audit Trail concerns operation: usage of the skill should be logged, and the Cookbook gives compliance as the reason for keeping that log.